**Q: My Claude Code slash command needs the user to choose between a few setups, each with pros and cons. I've been assuming I should just cram that into command arguments. Is that the intended approach?**

No. The command-development skill in the plugin-dev plugin (`anthropics/claude-plugins-official`) says that some user input doesn't work well with simple arguments, and your situation is the first example it gives: choosing between multiple complex options with trade-offs. Its other examples are selecting multiple items from a list, making decisions that require explanation, and gathering preferences or configuration interactively. For all four, the skill recommends calling the AskUserQuestion tool while the command is executing rather than relying on command arguments. That tool shows the user a question with labeled options, each carrying a description, so the pros and cons appear at the moment of choosing.